A 600k-token collection of documents is three times what Claude Haiku 4.5 can hold, as that model stops at 200k tokens. Claude Haiku 5.5 has space for it, and the developer doesn't have to change code to gain the extra capacity. Cost is the point to watch, since long prompts are billed at higher prices under long context pricing. The capacity comes from the 1M token context window of Claude Haiku 5.5.